**From a stated need to a feature: Claude Platform releases of April 2026**

Developers usually describe a problem before they know a feature's name. Each request below is matched with a release that addresses it.

**"My coding agent works for an hour and has millions of tokens to spend."** The `xhigh` effort level was added to Claude Opus 4.7 on April 16, 2026, for this profile: long-running agentic and coding tasks of over 30 minutes with token budgets in the millions. It ranks above `high` and below `max`, and it required no beta header.

**"I want the model to know how much room is left and to wrap up properly."** Task budgets launched in beta on Claude Opus 4.7 the same day, with the `task-budgets-2026-03-13` header. The budget is an advisory token figure for the full agentic loop, which includes thinking, tool calls, tool results, and output. Claude Opus 4.7 watches a running countdown, prioritizes accordingly, and finishes gracefully as the budget runs down.

**"My screenshots are larger than 1,568 pixels on the long edge."** Claude Opus 4.7 raised that maximum to 2,576 pixels on April 16, 2026, for better computer use, screenshot understanding, and document analysis. The support was automatic. The cost to plan for is tokens, because images might use up to approximately 3x more image tokens than on prior models.

**"I want Claude to have current reference material while it helps me build on the Claude API."** The Claude API skill, an open-source Agent Skill released on April 29, 2026, covers the Messages API and Claude Managed Agents across eight languages. Claude Code bundled it, and the `anthropics/skills` GitHub repository holds it at `skills/claude-api`.